`client.files.upload({ file })`, once awaited, yields an object describing the file now held by the Claude Files API. Its `id` is the file ID, the value that later goes into `file_id` in a Messages API content block. Its `size_bytes` gives the file's size in bytes. The method needs TypeScript SDK 0.119.0 or later and no beta header.

```typescript
import Anthropic, { toFile } from "@anthropic-ai/sdk";
import fs from "fs";

const client = new Anthropic();

const uploaded = await client.files.upload({
  file: await toFile(fs.createReadStream("report.pdf"), undefined, {
    type: "application/pdf",
  }),
});

console.log(`File ID: ${uploaded.id}`);
console.log(`Size: ${uploaded.size_bytes} bytes`);
```